**Browser use models on the Claude API, Google Cloud, and Anthropic-hosted Foundry**

The browser use tool (`browser_toolset_20260801`) is available through the Messages API with one shared model list on the Claude API, Claude Models on Google Cloud (Anthropic managed), Claude Models on Google Cloud (Google managed), and Microsoft Foundry (hosted on Anthropic). The list is Claude Fable 5.2, Mythos 5.2, Fable 5.1, Mythos 5.1, Fable 5, Mythos 5, Opus 5.6, Opus 5.5, Opus 5, Opus 4.8, Sonnet 5.6, Sonnet 5.5, Sonnet 5, and Haiku 5.5.